**Grouping hundreds of threads under the run that made them**

An agent in Claude Managed Agents (beta) starts a dynamic workflow run to process a large batch of records, and thread after thread is announced on the session stream. An interface may want to fold those under one heading while listing ordinary subagents separately. The announcement itself has the answer: in `session.thread_created`, a non-null `workflow_run_id` is the id of the workflow run that owns the thread, and `null` means that the thread is not part of a run.